**Q: I jump between clients all day and worry I'll end up drafting under the wrong one. What actually happens when I change matters in litigation-legal?**

The command is `/litigation-legal:matter-workspace switch <slug>`, from the `matter-workspace` skill in Anthropic's litigation-legal plugin, and it takes three steps. Claude is told first to confirm that `matters/<slug>/matter.md` exists, and to offer `/litigation-legal:matter-workspace new <slug>` if it does not. Next, it edits one line in the practice-level CLAUDE.md, the plugin's practice profile. Switching to a matter with the slug `acme-msa-2026` would leave that line reading:

```
Active matter: acme-msa-2026
```

The last step addresses your worry: the skill has Claude show you the `matter.md` summary so you can confirm that you are on the right matter.